**Q: When Apollo can't match the person I asked for, enrich-lead just takes its best guess and enriches that one, right?**

No, the choice goes to you. If the call to `apollo_people_match` fails to match, the Apollo plugin's enrich-lead skill tells Claude to try a search with `mcp__claude_ai_Apollo_MCP__apollo_mixed_people_api_search`, this time using looser filters. Claude is then to present the top 3 candidates and ask you to pick one. Once you have picked, the skill has Claude re-enrich, which means running the person enrichment again for the candidate you chose. The fallback has four parts in order: a looser search, three candidates, your selection and a new enrichment.